# Design note: moving a Claude Code subagent workflow to `claude -p`

This note covers a workflow in which one Claude Code subagent spawns nested subagents. It was built in an interactive terminal and will now run through `claude -p`. The first point applies equally to the Agent SDK.

## Reports can arrive separately

Interactively, a subagent that starts background subagents waits for them before finishing, so only its own summary reaches the user. With `claude -p` and the Agent SDK, the spawner waits for foreground nested subagents only. A background nested subagent that outlives its spawner delivers its report to the main conversation, and the design must accept results on that path.

## The task message carries the context

Apart from forks, subagents start in a fresh, isolated window. They lack the full conversation history, the skills invoked so far, and the files Claude has read. What they have is the delegation message Claude composes, plus, in auto mode, possibly copies of the user's recent messages. Details the subagents depend on should be stated clearly in the request.

## Concurrency has a cap

Claude Code limits how many subagents Claude runs at once per session. `Concurrent subagent limit reached` is temporary: Claude can launch more after running subagents complete. Capacity planning should account for the special cases:

- Resumed subagents and `/subtask` forks are counted but never blocked.
- Workflow agents and agent team teammates are not counted.
- An Ultracode session is not subject to the limit.